**Git worktrees**

Git worktrees act as an extension of Git's branching functionality. They let you create complete copies of a project in separate directories on your machine. That makes them well suited to running Claude Code in parallel, where every instance needs an isolated workspace so that it doesn't modify files another instance is editing. The condition for using them is simple: if Git already manages the project, worktrees are available immediately.